**Q: I'm pretty new to all this. I've used Claude Pro for a while to draft stories and I'd like to close the account, but I don't want to lose my work. Is there anything I should do beforehand?**

Yes: export your data before you delete. Anthropic recommends this for anyone with a consumer Claude account (Free, Pro or Max) who wants to keep their data, since deletion is permanent and saved chats become inaccessible once it's done. The export has to come first. As a Pro subscriber, you also need to cancel your subscription in Billing settings and wait for the current subscription period to end before the account can be deleted. Make sure you have your export before you click "Delete Account."